Skills compound across teams over time, according to Anthropic's Claude adoption roadmap for financial firms. A skill built for one team can be adapted for another when their work shares workflows or structure. The roadmap's example is a fraud review workflow and an AML (anti-money laundering) check workflow, which share most of their structure. It adds that bringing on a second team usually goes faster than the first, and the firm's skill library grows.